# Troubleshooting: an MCP client hangs on `tasks/result`

**Applies to:** the experimental `tasks` feature of the Model Context Protocol (MCP) `2025-11-25` specification. That feature let a receiver of a tool call, elicitation, or sampling request hand back a poll handle in place of blocking for the final result.

**Symptom:** a task reports `input_required`, the client calls `tasks/result`, and the call does not return until the whole operation has finished. The connection stays open the entire time.

**Cause:** this is how the experimental flow was specified. On seeing `input_required`, the client was required to call `tasks/result` prematurely so that the server had an SSE stream on which to side-channel its elicitation or sampling requests. The method then blocked to the end of the operation. SEP-2663, the Tasks Extension proposal created on 2026-04-27, names this a "blocking trap" for two reasons. It forced long-lived persistent connections that many clients and servers do not want to implement. It also conflicts with SEP-2260, which disallows unsolicited server-to-client requests, so the SSE semantics that justified the blocking no longer apply.

**Resolution in the redesign:** SEP-2663 removes `tasks/result`. The polling lifecycle is consolidated into `tasks/get` and a new method, `tasks/update`. A task response is identified by the discriminator `resultType: "task"`, and the `Task` shape itself carries the task status, the in-progress server-to-client requests, and the final result or error.

**Caution:** SEP-2663 has Final status and does not reflect protocol changes made after finalization. Confirm exact requirements in the current MCP specification and its changelog.